Each account in the CRM of a dark-web monitoring service lists a billing contact, a daily user and a technical lead. The developer automating outreach wants one customer to connect to an Anthropic program and considers mailing all three, plus an old group alias.

On Claude Platform, the thing being delivered is an enrollment link. It lets an end customer tie their user profile, the ID that marks their Claude API traffic, to their own Anthropic organization in the Verification Portal. Two rules decide the recipient. Whoever holds the link can use it until it expires, so it belongs only with the customer it was created for. Linking is also limited to admins and owners of that customer's Anthropic organization.

The developer should drop the alias, ask the customer who administers or owns their Anthropic organization, and send the link to that person.